Include order is marked critical in the Build Errors Guide of the Zoom plugin, because the headers of the Zoom Video SDK for Windows have dependency issues. The guide asks for an exact sequence: `<windows.h>` first, `<cstdint>` second (for `uint32_t`), standard library headers next, and the four SDK headers last.

```cpp
#include <windows.h>           // MUST be first
#include <cstdint>             // MUST be second (for uint32_t)

// Standard library
#include <iostream>
#include <string>
#include <vector>
#include <map>
#include <fstream>
#include <thread>

// SDK headers
#include "zoom_video_sdk_api.h"
#include "zoom_video_sdk_interface.h"
#include "zoom_video_sdk_delegate_interface.h"
#include "zoom_sdk_raw_data_def.h"    // For YUVRawDataI420
```